A startup founder who rarely looks at the accounting system types "show me the settings" into Claude Code, where the TRES Finance plugin is installed. He has no particular option in mind and does not know the field names.

For a vague request like this, the tres-settings-management skill tells Claude to offer ten categories, each with a plain-language explanation of what it controls. They are Cost Basis, Commit Pipeline, Internal Transfers, Pricing, ERP Integration, Dashboard & Features, Staking, Reconciliation, Reports and Platform Collection.

The explanations are short. Cost Basis, for instance, is how gains and losses are calculated, and Platform Collection is which blockchains and exchanges are enabled. Choosing a category narrows the request, which fits another instruction in the skill: when reading organization settings, Claude is told never to request all fields at once and to pick the category relevant to the question.